**Which label results include a list and which include a reason (Inference hooks)**

Parsing the Microsoft Purview label report on an upload means expecting different fields per outcome. A completed read supplies `labels`, up to 16 of them and unordered, and zero entries signals that Anthropic found no label. That outcome is `type` `found`, which has no `reason`, and neither does `not_applicable`. The other two outcomes, `unreadable` and `not_checked`, add a `reason`. In Inference hooks (Claude Enterprise only), this report is `file.sensitivity_labels`. It arrives in file frames, the beta upload-check requests that Anthropic sends to your AI security server.

```json
{ "type": "not_checked", "reason": "failed" }
```